**`/code-review` and its `--fix` flag**

`/code-review` is a Claude Code command that you run from your own terminal to check a fix before pushing it. It performs its own review of your diff. Adding `--fix` applies the findings from that review to your working tree:

```
/code-review --fix
```

The findings it applies come from this local review, not from the comments that the hosted Code Review service posted on the pull request.